Renewal Watcher, the contract-renewal managed-agent cookbook in anthropics/claude-for-legal, has a weekly default cadence. Its README says that high-volume teams should run it daily and that small teams can run it monthly. The cookbook does not schedule itself, so whichever cadence is chosen lives in the deploying team's own workflow engine.